# Questions and answers: Claude Academy's AI Fluency for Scientists (beta)

**What kind of course is it?**
It is a structured program on Claude Academy, marked beta, about approaching your scientific work in an AI-fluent way.

**How long does it take, and is there a badge?**
Expect roughly 3 hours across 40 lessons. No completion badge is given.

**I have never used an AI tool. Can I follow it?**
Yes. The course requires no AI experience. It addresses working life scientists, whether their work is at the bench, computational or clinical.

**Are the lessons lectures?**
Mostly not. The majority are hands-on exercises in Claude, and each lesson takes between 2 and 7 minutes.

**The answers I get from AI are too general for my research. Does the course address that?**
It does. Its explanation is that AIs tend toward generic answers unless they are given context about your work. One part of the course covers what to provide and how to make it persist between sessions. You come out of that part with an AI that already knows your research, methods and goals, plus five experiments to try with it.

**A new model has strong public scores. Will it be better for my work?**
The course holds that such scores say little about your own work. It has you set up a personal benchmark that can be rerun, so that when a model is released you can find out in minutes whether it does better on the tasks that matter to you.